The Plugins API handles plugins themselves: it uploads a plugin, changes what the plugin contains, and lists the plugins that an organization has. It is separate from the Bundle plugins endpoints of the Claude Tag API (beta, Claude Enterprise organizations only). Those endpoints read and replace the list of plugins that a Claude Tag Bundle loads, where a Bundle is what gives Claude tools in Slack channels and workspaces.